`audioOptions` and `videoOptions` are the two fields of `JoinSessionConfig` that hold audio and video settings in the Flutter Video SDK example of the Zoom plugin for Claude (anthropics/knowledge-work-plugins). Each one takes a Dart map. The audio map sets the keys `connect` and `mute` to `true`, while the video map has the single key `localVideoOn`, also `true`.

```dart
audioOptions: {'connect': true, 'mute': true},
videoOptions: {'localVideoOn': true},
```